For a quarterly review, an operations manager needs to state how many projects and artifacts each team member built in claude.ai. She has been fetching every day separately and adding them up in a spreadsheet, worried that a longer window would only give estimates.

One request is enough. On a Claude Enterprise plan, with an API key that has the `read:analytics` scope, the List User Activity endpoint aggregates over a range when given `starting_date`:

```
GET /v1/organizations/analytics/users?starting_date=2026-10-01&ending_date=2027-01-01
```

The end date is exclusive. In this date-range mode, `chat_metrics.distinct_artifacts_created_count` and `chat_metrics.distinct_projects_created_count` are exact. A creation happens on exactly one day, so daily counts cannot overlap, and their sum equals the true number of distinct creations in the window. Other distinct fields, such as `distinct_projects_used_count`, are only approximate over a range.